Amira, a research assistant, needs to load her zip file a second time to pick up something the first pass skipped, and she worries about ending up with two of every conversation.

Importing the same export file again into Claude Desktop on third-party (3P) doesn't create duplicates, with two exceptions. Duplicates can appear if the first import couldn't copy a session's attached files or output files, or if the automatic copy has since copied the imported data to a new configuration. A repeat import of the same file also brings back any design or slide deck that she deleted on the new device.

A new export behaves differently. If Amira keeps working on the old laptop and exports again, a session that changed there since the last export arrives as a separate session. A design or deck already on the new device isn't updated by importing again.